Starring and unstarring a channel or a contact user in Zoom chat is done through a single API, named Star or unstar a channel or contact user. At the account level, the classic OAuth scope associated with it is `chat_event:write:admin`, described as "Manage account's chat event info". No other API is listed under that scope. This mapping comes from the Zoom plugin's oauth skill reference, `classic-scopes.md`, in the GitHub repository anthropics/knowledge-work-plugins.